An application security engineer is drafting one very long prompt meant to check every code change for everything, and she asks whether splitting the job would work better. Anthropic splits it. Deputy CISO Jason Clinton wrote in his July 21, 2026 article on Anthropic's AI-native software development lifecycle that when a pull request is opened at Anthropic, multiple agents automatically review it. Each is designed and scoped to a specific, narrow focus and uses RAG (retrieval-augmented generation) for additional context and memory of past incidents.

Clinton argues that this is much more effective than one mega-prompt or super security agent, for three reasons. The agents do not share biases and blind spots. If one is compromised or makes a mistake, the other reviewers can catch it. Effort also isn't spread too thinly across multiple focus areas.